**Am I right that the case-brief skill in the claude-for-legal law-student plugin pulls my preferred brief format from a saved file?**

Yes. The first step of `/law-student:case-brief` is to load this file:

```
~/.claude/plugins/config/claude-for-legal/law-student/CLAUDE.md
```

From it the skill takes your outline and brief preferences, meaning format and depth, along with your learning style. The plugin's two learning styles are drill-me and explain-to-me, and in drill-me mode the skill asks you to state the holding first. If the file records no format preference, the skill falls back to its own default template.